**Q: A big chunk of my week goes to onboarding and offboarding requests in Freshservice. I assume the Claude plugin offers the same set of tools for both, just with the name swapped?**

Close, but the two sets don't match exactly. The Freshservice plugin for Claude has three tools on each side. For onboarding, they are `createOnboardingRequest`, `fetchOnboardingRequests` and `fetchOnboardingRequestForm`. For offboarding, they are `createOffboardingRequest`, `fetchOffboardingRequests` and `fetchOffboardingRequestTickets`. The first two in each set mirror each other: one to create a request and one to fetch requests. The third differs, since the onboarding set has a tool named for the request form and the offboarding set has one named for the request's tickets.